To keep stopped agent schedules from springing back to life during a recovery of self-hosted Claude Managed Agents, pause them before any server is started. A scheduled deployment that was paused or archived later than the backup loses that pause or archive and may resume starting sessions at its set times. The operation responsible is the backup restore, which reverses those later changes.